When a hand-written paging loop rebuilds its request for each page of the beta Claude Tag API (Claude Enterprise organizations only), only the `page` cursor should differ from one request to the next. Everything else in the query has to match. If the loop changes whether stored or inherited values are selected, the API answers `400`. That selection is made by `include_inherited` (Java, PHP: `includeInherited`; C#, Go: `IncludeInherited`).